# Worked example: connecting Claude Code to a gateway on Windows

Priya works on Windows, and her team gave her a base URL and a bearer token for its LLM gateway, the proxy that sits between Claude Code and the model provider. She wants every project on her machine to use it.

She starts in PowerShell rather than in Claude Code. A one-token request sent straight to the gateway checks the URL and token on their own, so any failure is the gateway's and not her configuration's. The test command reads shell variables, which she must set even if she has also stored the values in a settings file:

```powershell
$env:ANTHROPIC_BASE_URL = "https://llm-gateway.example.com"
$env:ANTHROPIC_AUTH_TOKEN = "sk-gateway-key"

Invoke-RestMethod -Method Post -Uri "$env:ANTHROPIC_BASE_URL/v1/messages" `
  -Headers @{ "Authorization" = "Bearer $env:ANTHROPIC_AUTH_TOKEN"; "anthropic-version" = "2023-06-01" } `
  -ContentType "application/json" `
  -Body '{"model": "claude-sonnet-4-6", "max_tokens": 1, "messages": [{"role": "user", "content": "."}]}'
```

Had her gateway expected keys in the `x-api-key` header, she would have replaced the `"Authorization"` hashtable entry with `"x-api-key" = "$env:ANTHROPIC_API_KEY"`.

The gateway replies with an error saying that the model is unknown. Priya treats this as good news: the gateway authenticated her request first and only then rejected the model name, so her URL and token both work. A response containing a `content` field would have proved the same thing.

With the values confirmed, she moves them into the `env` block of `%USERPROFILE%\.claude\settings.json`. That is the Windows path of `~/.claude/settings.json`, the Claude Code settings file that applies to all of a user's projects.